# Code review: a scheduled axt-verify job

This Bash job verifies an Access Transparency transparency log (beta) with Anthropic's `axt-verify` binary.

```bash
until axt-verify --org 25f6429a-3293-49bf-afed-cb312911554b \
  --state /var/lib/axt-verify/shared.state \
  run
do
  sleep 60
done
```

**The loop retries every failure.** Only status `3` calls for running again. It signals an incomplete run, caused here by network errors, rate limiting or server errors outlasting the retries, an unexpected response, or an unwritable state or `--save` file. Progress already verified is stored in the state file. After a first successful run, a lasting `3` should be escalated, not looped on indefinitely.

**Status `2` needs a correction.** The snippet never sets `ANTHROPIC_COMPLIANCE_ACCESS_KEY`, and its absence yields `2`. So do a missing or malformed flag, a `401` or `403` on the key before a checkpoint verifies, and a state file that is unreadable or tied to another origin. The name `shared.state` invites that last error, so give each organization its own file.

**Status `1` must alert someone.** Handle one case first. When all new events fail because their inclusion proofs miss the signed root hash, an old release may be unable to rebuild the log's newest entry format, the leaf version. Preserve the output and a copy of the state file, then run the newest release on the original file. Failures that persist, or that occur on the newest release, are a security finding.

**Respect organization boundaries.** Any event whose `organization_uuid` differs from `--org` fails. If this parent-organization job gains an `events FILE` step, split multi-child exports first.

**No checkpoint is archived.** Add `--save FILE` to write each verified checkpoint, the log's signed summary, verbatim. Archive it in storage you control, perhaps daily. A later `--from FILE` obliges the log to prove it still extends that checkpoint.